**Q: What does the Python loop look like for programmatic tool calling, where Claude's script calls my tools in a container?**

With the Messages API on `claude-sonnet-5`:

```python
messages = [{"role": "user", "content": QUESTION}]
container = None
while True:
    resp = client.messages.create(
        model="claude-sonnet-5", max_tokens=4096,
        tools=TOOLS, messages=messages, container=container,
    )
    if resp.stop_reason not in ("tool_use", "pause_turn"):
        break
    container = resp.container.id
    messages.append({"role": "assistant", "content": resp.content})
    if resp.stop_reason == "tool_use":
        messages.append({"role": "user", "content": run_tools(resp)})
```

`TOOLS` holds the code execution tool plus your tools marked with `allowed_callers`, and `run_tools` is your own function that runs each tool call and returns the results. `container` starts as `None`, then takes `resp.container.id` so the container's ID goes back with later requests. Tool results are appended only on `"tool_use"`. On `"pause_turn"`, the loop sends the response back and continues. Any other `stop_reason` ends it.